`anthropic-java-core`, `anthropic-java-client-okhttp` and `anthropic-java` together form the Anthropic Java SDK for the Claude API. The first holds the core logic, the second adds the clients that depend on OkHttp, and the third exposes the APIs of the other two. Dividing the SDK this way lets a project replace the default HTTP client and avoid pulling in dependencies that it doesn't need.